**Worked example: shared reference notes and untrusted scripts**

A team builds a coding helper on Claude Managed Agents through the Claude API, using self-hosted sandboxes (beta, header `managed-agents-2026-04-01`). Two users submit scripts that the team does not trust, and each session reads style notes from a memory store, which Anthropic hosts and the team's worker process copies into the sandbox.

**Separating the users.** The environment service key, `ANTHROPIC_ENVIRONMENT_KEY`, is scoped to one environment's work queue. With both users in one environment, the key would reach all their sessions. The team treats each user as a trust boundary and provisions a workspace and environment for each, so a key reaches one user's sessions only.

**Protecting the notes.** The store is attached with `read_only` access. In a test session, an `edit` call on `style.md` in the store's directory is refused, as a `write` call would be. The worker uploads nothing from the directory, and a write sent to the memory store endpoints with the session's `secret`, its per-session credential, would be rejected.

**Finding the gap.** Next, a `bash` command appends a line to `style.md`, and it succeeds, because the setting guards against upload and leaves local modification possible. Later tool calls read the extra line, and the worker does not put the original back. When a new version of `style.md` lands in the store while the worker is still serving the session, the next sync replaces the local file with that version.

**Closing it.** For an agent whose notes must stay unchanged locally, the team disables `bash` and assigns no custom tools or MCP servers that write to the sandbox's filesystem. Served from the sandbox, those run with the worker's permissions.